`environments.create`, `agents.create` and `sessions.create`, all under `client.beta` in the Anthropic Python SDK, together start a Claude Managed Agents run. The first returns an environment. The second returns the agent, a persistent object holding the model and tools. The third joins them through its `agent` and `environment_id` parameters and can only reference an agent that was created beforehand.

```python
import anthropic

client = anthropic.Anthropic()

environment = client.beta.environments.create(
    name="my-dev-env",
    config={
        "type": "cloud",
        "networking": {"type": "limited", "allow_package_managers": True, "allow_mcp_servers": True},
    },
)
agent = client.beta.agents.create(
    name="Coding Assistant",
    model="claude-opus-5-6",
    tools=[
        {
            "type": "agent_toolset_20260401",
            "default_config": {"enabled": True, "permission_policy": {"type": "auto"}},
            "configs": [
                {"name": "web_fetch", "enabled": False},
                {"name": "web_search", "enabled": False},
            ],
        },
    ],
)
session = client.beta.sessions.create(
    agent={"type": "agent", "id": agent.id, "version": agent.version},
    environment_id=environment.id,
    async_tools={"type": "enabled"},
)
```